While tidying up a configuration, Ibrahim, a systems administrator at a nonprofit, deletes the lines that connected a workspace to outside storage. He expects the next plan to disconnect it, but Terraform reports no change.

That is the expected behavior. In the Anthropic Terraform provider (public beta), those lines belong to `inference_data_privacy` on `anthropic_beta_workspace`, the block that sets where retained inference data and transcript copies go and whether Anthropic's human review applies. Terraform manages only the members of that block that are set. If a member, or the whole block, is taken out of the configuration, the workspace keeps the values it has and Terraform plans no change.

To detach External Storage, Ibrahim has to state it: he sets the member to `{ internal = {} }`, or, with zero data retention, sets `safeguards_storage` to `{ none = {} }`.